Refund requests at a food-delivery startup are handled by a Claude agent that credits accounts and notifies customers. Running eighty test cases against it, round after round, would hand out real credits.

The claude-api skill's eval workflow (`/claude-api build-eval`) says to choose the invocation nearest to production that remains safe to repeat N times in a row. There are three options:

1. Call the app's real entry point directly.
2. Hit the real production API or endpoint with test or mock user IDs. The code path is real, while the activity belongs to a test account that is isolated and easy to clean up.
3. Call a thin test-mode wrapper around the entry point that mocks only production-touching dependencies, such as DB writes, outbound emails and external side effects, and keeps the rest real.

If test accounts contain the credits and notifications, the second option fits; otherwise the third does.